Ingrid, a site reliability engineer, opens her tracing dashboard and sees new entries around every call to Claude on Amazon Bedrock. Nobody on the team wrote code to produce them. The only recent change was a package upgrade.

Version 0.35.0 (2026-10-14) of `@anthropic-ai/bedrock-sdk`, Anthropic's TypeScript Bedrock SDK, added native OpenTelemetry tracing. If an app registers a global tracer provider, as Ingrid's does, the SDK creates spans (the timed records that make up a trace) with it after the upgrade. Those spans are exported with the rest of the app's traces. Requests also get trace context headers from the global propagator.

Ingrid can keep the spans with no further setup. To turn tracing off, she passes `openTelemetry: false` to the client or sets an environment variable:

```
ANTHROPIC_OPEN_TELEMETRY=false
```